Reviewing every change, screening it for privacy and security risk, and confirming its behavior after shipping became the new bottleneck at the healthcare company Doctolib once code was being written faster with Claude Code. Anthropic's case study notes that running every check on every change by hand was not realistic. Doctolib Staff Engineer Nicolas Klarman said the company's goal is to put in place comprehensive checks that people cannot consistently carry out because of time constraints.